**Claude Tag says the app needs re-approval when I ask it to notify a group**

*I asked Claude to notify our support user group in Slack. Instead of doing it, it answered with something about re-approving the app. Did I phrase the request badly?*

Your phrasing is not the cause. Mentioning a user group requires a particular Slack permission, and that reply means the Claude app in your workspace predates it. Claude Tag responds with re-approval guidance in place of the mention when this happens. Rewording the task won't supply the permission. The fix belongs to a Slack admin, so ask one to re-approve the Claude app for your workspace, and then make your request to notify the group again.